**Recognizing that a federation rule was created**

HTTP status 200, together with a JSON object whose `type` reads `"federation_rule"`, signals that the Claude API has created a rule linking an external OIDC identity to a service account. The same object reports the rule's tagged ID in `id`, with a value such as `fdrl_01SDCCSbTxrXDpWc1phhtcfK`. This is the `FederationRule` object that comes back from a successful call to the Create Federation Rule endpoint, `POST /v1/organizations/federation_rules`.